Ruby on Rails, Next.js and Terraform are among the technologies in Classmethod's stack, and one coding tool supports all of it, according to Anthropic's customer story about the Japanese cloud integrator. Implementation driven by GitHub Issues and the handling of test descriptions go to that same tool, Claude Code. As Classmethod put it, "Claude Code handles GitHub ISSUES-based implementation and test descriptions."